**The HTTP status was 200, so the tool search must have worked. Right?**

Not necessarily. On the Claude API, a tool search that fails during execution still produces a 200 response, with the failure described in the body. Look for a `tool_search_tool_result` block whose `content` has `"type": "tool_search_tool_result_error"`, an `error_code` and an `error_message`. With the regex variant, where Claude writes the search pattern, a malformed pattern yields `invalid_tool_input`:

```json
{
  "type": "tool_search_tool_result",
  "tool_use_id": "srvtoolu_01ABC123",
  "content": {
    "type": "tool_search_tool_result_error",
    "error_code": "invalid_tool_input",
    "error_message": "Invalid regular expression pattern: missing ) at position 1"
  }
}
```

Inspect that inner `type` as well as the status code before recording a search as successful.